**Three tools, three ways of getting in**

A consultancy's operations manager wants three services available in Claude for Word, which the firm runs through an LLM gateway. The research service has personal logins, the internal toolbox takes a shared key, and the public docs service is open to anyone.

A single `mcp_servers` array covers all three. The Claude Office add-ins on third-party platforms treat each remote MCP server in it as a connector:

```json
[
  { "url": "https://mcp.example.com/mcp", "label": "Research" },
  {
    "url": "https://tools.example.com/mcp",
    "label": "Internal tools",
    "headers": { "X-Api-Key": "sk-tools-xxxxx" }
  },
  { "url": "https://docs.example.com/mcp", "label": "Public docs", "discover": false }
]
```

"Research" has no `headers`, so `discover`, the OAuth sign-in switch, defaults to `true`. "Internal tools" authenticates with a static header, and `discover` defaults to `false`. "Public docs" needs no authentication and sets `"discover": false` explicitly, which stops the add-in from offering a sign-in.